`evaluated_at` is a timestamp field in the response of the Compliance API's Security posture endpoint, `GET /v1/compliance/organizations/{organization_id}/security_posture`. The endpoint evaluates every one of the organization's security controls when the call arrives, and this field holds the time of that evaluation. It appears at the top level of the response, next to the organization's ID:

```json
{
  "type": "security_posture",
  "organization_id": "91012d09-e48b-438e-a489-1bebfd8fa6f9",
  "evaluated_at": "2027-02-09T09:00:02.417305Z"
}
```

The example is abridged and omits `comments_status` and the `controls` array. A change from the last few minutes might not show in the results.